**How soon after pausing can the pause be lifted?**

Someone who paused the wrong agent on a self-hosted Claude Managed Agents server might want to reverse it within seconds. Doing so has two risks. An earlier message can get an answer from the agent, and an open tool call can be run by a worker with no prompt from the client. The safeguard is to retrieve the agent repeatedly and hold the unpause request until `status.type` reads `paused`. Even then, expect that approval-gated calls and custom tool calls may still be open.